Parts in the same request for quote often call for different answers, so the claude-for-manufacturing plugin's intake form records a `bid` or `no_bid` suggestion for each line in `line_recommendation`. The choice that governs quoting belongs to the estimator, who alone changes it among `draft`, `confirmed` and `declined`. Any line marked `declined` is left unquoted by `quote-build`. That estimator-controlled value is the required field `line_bid_decision`.